**Q: What exactly do I have to write for the Starting Position Snapshot?**

The "Starting Position Snapshot" in Claude Academy's "AI Fluency for Creative Work" asks for three short pieces. First comes your gut stance: one unpolished paragraph on your current relationship to AI in your creative work, such as curious, hostile, already using it, avoiding it or conflicted. Part I asks which of five concerns resonates most, and what experience or fear sits behind it. The five are authenticity anxiety, dependence, settling for good enough, slop fatigue and guilt by association, and "What I do is worthless." Part II is a single sentence that completes "By the end of this course, I want to be able to..."